Zero data retention (ZDR) does not cover Claude Managed Agents (beta), and that includes vaults, its store for end users' third-party credentials. One exception exists: self-hosted Managed Agents under Legacy ZDR. A Managed Agents session is a stateful resource, and its transcript remains stored until the developer deletes it.